An "Unresolved external symbol" error while building a Windows application with the Zoom Video SDK points to a missing library rather than a missing delegate method. The partner-built Zoom plugin's common-issues guide (anthropics/knowledge-work-plugins) resolves it through the linker settings. The developer adds `$(SolutionDir)SDK\lib` under Additional Library Directories and then names the library itself under Additional Dependencies. The library that was left unlinked, and the value to enter in that second field, is `sdk.lib`.